`"prompt"`, `"tool_call"`, and `"file"` are the three values that name an Inference hooks event, and they appear in the top-level `type` field of the request body. An AI security server, the HTTPS service a Claude Enterprise organization runs to return verdicts, reads that field to learn which frame it received. It should not count on seeing all three kinds, since an organization can receive some and not others. A value outside the list must also be handled gracefully.